**`revoke-key` and its `-key-id` flag**

`revoke-key`, a command of the self-hosted Claude Managed Agents admin CLI `cma-server-admin`, revokes the environment key whose ID you pass as `-key-id`. Its other flags match those of `mint-key`: `-base-url`, `-env` and `-key-file`. Running `list-keys` with those same three flags shows the ID to use. Wait until no worker uses the key, because a worker on a revoked key gets a `401` error and gives up its session.

```bash
echo "$ANTHROPIC_API_KEY" | ./cma-server-admin revoke-key \
  -base-url http://127.0.0.1:8400 -env env_01595EKxaaTTGwwY3kyXdtbs \
  -key-id etok_01AbCdEfGhIjKlMnOpQrStUv -key-file -
```

`ANTHROPIC_API_KEY` holds the server API key.